Finding out which sandbox belongs to which session, and when it was created, takes one query per environment namespace in self-hosted Claude Managed Agents on Kubernetes. The session comes from the `anthropic.com/session-id` label and the time from `.metadata.creationTimestamp`. On Google Kubernetes Engine (GKE), the resource is `sandboxes`, and the `NAME` column holds the sandbox name:

```bash
kubectl -n cma get sandboxes -o 'custom-columns=NAME:.metadata.name,SESSION:.metadata.labels.anthropic\.com/session-id,SANDBOX:.status.sandbox.name,CREATED:.metadata.creationTimestamp'
```

Outside GKE, the resource to query is `sandboxclaims`, and the name appears under `SANDBOX`.